**Q: I built a monthly report with report-builder. I figure I now need to run some separate scheduling command to make it repeat?**

You don't. In Anthropic's Small Business plugin, scheduling is a property of the report-builder skill itself, so no separate command is needed. The cadence, meaning how often the report runs, is part of the definition that the skill saves. If the owner asked for a cadence, the skill tells Claude to confirm it in a single line. Its example for a monthly report reads: "Saved. I'll run this the first Monday of each month."